**Streaming tool input per tool**

Whether a custom tool's input parameters arrive piece by piece can be controlled for each tool in the Claude beta Messages API. Leaving the setting at `null`, its default, defers to the behavior that the beta headers imply. Choosing `false` turns streaming off for that one tool, and this holds even when the fine-grained-tool-streaming beta is active. Choosing `true` sends parameters as they are generated, with types inferred on the fly and without buffering the complete JSON. The field is `eager_input_streaming`:

```json
"eager_input_streaming": false
```